**Why a new Claude chat may drop a formatting request**

A user gets tables in one Claude conversation, opens a fresh chat with memory turned off, repeats the question, and likely gets no table. The reason is where the request was placed. A message such as "From now on, any answer you give me should be in the form of a table" is an instruction typed into one chat. It should hold inside that conversation, but the new, empty chat contains none of the earlier messages.